**Passing a token expiry timestamp to a Managed Agents vault in Java**

A timestamp string such as `2026-05-15T00:00:00Z` is parsed into a date-time object before it is set as the expiry of an MCP OAuth credential. This applies to credentials in a Claude Managed Agents vault, which stores MCP server credentials, when using the beta API of the Anthropic Java SDK. Run the string through `parse` on `java.time.OffsetDateTime` and give the result to `.expiresAt(...)`. Creating a credential and updating one both work this way.

```java
var expiry = OffsetDateTime.parse("2026-05-15T00:00:00Z");

var auth = BetaManagedAgentsMcpOAuthUpdateParams.builder()
    .accessToken("xoxp-new-...")
    .expiresAt(expiry)
    .build();
```